Writing an onboarding checklist, a developer at a company that sells Claude-powered quoting software to print shops needs to settle who does what when a shop hosts its own S3 bucket. For a customer-held bucket under Enterprise Frontier Safeguards (EFS), the duties divide this way:

1. Before applying the Terraform file, the shop gives the company its AWS account ID, the bucket's name and the AWS region.
2. The company registers the bucket.
3. The shop applies the file with its `user_profile_id` and reports that the apply is done.
4. The company, not the shop, presses **Test setup**.

Wherever the setup instructions mention the Claude Console or say to contact Anthropic, the shop turns to the company instead, so the checklist should name a contact person there.